**The callback URL `https://claude.ai/api/mcp/auth_callback`**

`https://claude.ai/api/mcp/auth_callback` is the callback URL to set on an OAuth client that you register yourself for an MCP server connector in Claude Enterprise, including a server reached through an MCP tunnel. Registration happens at the authorization server (your identity provider), and you record the resulting client ID. Such a client is required when the authorization server supports neither of two alternatives: dynamic client registration, or Claude's OAuth client, which relies on a Client ID Metadata Document.